**Code review: a cost table that mixes two task sets**

A pull request adds Anthropic's DeepResearch Bench II figures (research-agent tasks, run on the Claude Messages API on November 3, 2026) to a Python planning script:

```python
# effort -> (score gap vs. Claude Fable 5.1 in points, USD per task)
FABLE_5_2 = {"low": (-5.8, 1.49), "medium": (-7.0, 2.16), "high": (-4.7, 4.82)}
FABLE_5_1_COST = {"low": 3.85, "medium": 4.77, "high": 6.10}
```

**Comment 1.** The dollar amounts come from different task sets. Claude Fable 5.2's $1.49, $2.16, and $4.82 USD cover all 46 tasks it ran. The score gaps and the Fable 5.1 costs cover the 44 tasks that every setting answered and the judge fully graded. On those 44, Fable 5.2 cost $1.50, $2.20, and $4.86 USD, so use those. For a 46-task table, the matching costs are $3.85, $4.82, and $6.18 USD on Fable 5.1, $1.13 USD on Claude Sonnet 5.5 at `high`, and $1.69 USD on Claude Opus 5.5 at `medium`.

**Comment 2.** Store the 95% intervals with the gaps: -8.0 to -3.5 at `low`, -9.3 to -4.8 at `medium`, and -6.4 to -3.1 at `high`. None includes zero, so Fable 5.2 was cheaper and measurably lower-scoring at each effort level.

**Comment 3.** Label the Fable 5.2 row as pre-release. It ran before launch and skipped the four biology tasks in the 50-task subset, so no 50-task score exists for it.

**Comment 4.** Rename the cost field to say tokens. Each amount is the model's own tokens at list prices, read from the attempts' usage records and averaged over three runs. The evaluation harness's search and fetch tools added no charges.